Who could turn on span export for requests made through Claude Models on Google Cloud (Anthropic managed), and how? As of December 15, 2026, it took someone holding `roles/claude.admin`. That person registered an OpenTelemetry destination with the Admin API or in the Claude Console, and request spans were exported there by the API. The feature behind this was API tracing, which reached the platform on that date.